A QA engineer, Hollis, worries about one thing when an agent builds features on its own: a test could be recorded as successful without anyone, agent included, having looked at what the application actually did.

Two hooks in Anthropic's repository anthropics/cwc-long-running-agents address that worry together. In its Claude Code config, `.claude/hooks/track-read.sh` and `verify-gate.sh` deny marking a test as passing until evidence has been Read. Evidence here means something like a screenshot or a console log, and it has to have been opened by the agent.

With both hooks copied into Hollis's project, an attempt to mark a test as passing before opening any evidence is denied. The tracking works at the session level, so any screenshot that the agent opens unlocks one write to the results file.